A dedicated tool such as `send_email` is easy to gate in an agent built on the Claude API, while a bash call like `bash -c "curl -X POST ..."` is not. Gating means holding an action until something, such as user confirmation, allows it. Actions that require gating are natural candidates for their own tools, and reversibility is a useful criterion for spotting them. External API calls, sending messages and deleting data are hard to reverse, so they can be placed behind a confirmation from the user.